**Improving results on repeated or predictable desktop tasks**

A developer whose desktop agent does the same work again and again can show the model what success looks like: screenshots and tool calls from runs that went well, included in the prompt. Known tasks and a clear set of repeated issues belong in the system prompt as explicit guidance. Underlying both techniques is a basic practice: define the task clearly and spell out every step. These recommendations apply to Claude's computer use tool on the Claude API, where a supported model such as Claude Opus 5.5 operates a desktop through screenshots, mouse and keyboard.